The tax registration questionnaire, known in German as the Fragebogen zur steuerlichen Erfassung, is a form Claude can complete for a GmbH or UG, and a tool named `create_steuerliche_erfassung` carries its name. Claude can also look at ELSTER processes and prepare messages addressed to the Finanzamt, the tax office. These tax functions come with Legistry, a connector in the Claude marketplace.